**Q: How do the agents in the Deal Desk workshop divide the work?**

Deal Desk, Anthropic's Claude Managed Agents workshop app for M&A research on fictitious companies, puts one coordinator agent in charge. The coordinator delegates to four research sub-agents, and they run in parallel. It also reads lessons from prior deals out of a memory store. It can reach Linear through MCP plus a Vault, where MCP is the connection to Linear and the Vault holds the end user's Linear token; that integration is optional. What the coordinator finally emits is a graded investment thesis.